**Who answers when srt asks about a network request**

Some network requests in the Anthropic Sandbox Runtime (srt) are neither allowed nor denied outright but asked about, and some rule entries carry a `when` that has to be judged. Refusal is the outcome for both when no callbacks are provided. A library consumer, meaning a program that embeds srt rather than running the CLI, provides the answers through `network.ruleCallbacks.ask` and evaluates `when` through `ruleCallbacks.holds`.